**Q: To let Anthropic past our resource control policy for EFS storage, do I edit the statement's `Principal` element?**

The edit goes in the condition. For customer-owned storage in Enterprise Frontier Safeguards (EFS, in beta), add `aws:PrincipalAccount` beside `aws:PrincipalOrgID` under `StringNotEqualsIfExists` in the statement that denies outside principals:

```json
{
  "Sid": "EnforceOrgIdentities",
  "Effect": "Deny",
  "Principal": "*",
  "Action": ["sts:*", "s3:*", "kms:*"],
  "Resource": "*",
  "Condition": {
    "StringNotEqualsIfExists": {
      "aws:PrincipalOrgID": "o-exampleorgid",
      "aws:PrincipalAccount": "804820989669"
    },
    "BoolIfExists": { "aws:PrincipalIsAWSService": "false" }
  }
}
```

Should your statement already list accounts under `aws:PrincipalAccount`, put `804820989669` into that list and don't create a second line. Be aware of the reach: every principal in Anthropic's AWS account becomes exempt, for each action and resource that the statement covers.